**How a corporate login becomes a Google Cloud access token in Claude Desktop on 3P**

An organization whose staff authenticate with Entra ID, Okta or Ping can give them Claude models on Google Cloud's Agent Platform, formerly Vertex AI, without provisioning Google identities. Each user completes an authorization-code-with-PKCE login at the company's identity provider in the system browser. Claude Desktop on 3P then trades the resulting ID token for a Google Cloud access token at `sts.googleapis.com`, and it protects the identity provider's refresh token by encrypting it with the secure storage of the operating system. This authentication approach is called in-app Workforce Identity sign-in.